**Can Claude's scripts bypass the host allowlist in Claude Desktop on 3P?**

A script that Claude writes can reach hosts outside `allowedEgressHosts`, the list of hosts that shell commands can reach, and it can act with everything the user has access to, if a file or web page misleads Claude. The sandbox doesn't contain these scripts.

This exposure comes with Code Mode, the experimental Claude Code feature where Claude calls its tools through scripts that it writes. Administrators of Claude Desktop on third-party (3P) take on that risk when they let users enable Code Mode in sandboxed Code sessions, an option that needs Claude Desktop 19.39161.0 or later.